A Python developer building a travel itinerary agent has hand-written the loop around Claude's tool calls: read the requested call, check the arguments, run the flight or hotel function, send back the result, and repeat. Each new function adds more checking code, and a teammate is duplicating the same loop in a TypeScript service.

Tool helpers in Anthropic's Python and TypeScript SDKs target this boilerplate. Launched in beta on September 17, 2025, they simplify creating and executing tools in two ways. Type-safe input validation takes over the argument checking. A tool runner automates tool handling in conversations, which is the job of the hand-written loop. Both teammates are covered, since the beta launch included both languages. The helpers are described in the `anthropic-sdk-python` and `anthropic-sdk-typescript` repositories on GitHub.